App Attest credentials in Claude for Foundation Models, the beta Swift package that connects Claude to Apple's Foundation Models framework on the OS 27 betas, are device-bound and never sync or back up. After the first run, requests made with `.appAttest(clientID:)` reuse a short-lived token cached in the Keychain. When that token expires, renewal costs only a local Secure Enclave signature and one short round trip, or two round trips after an app relaunch. Renewal never repeats the attestation.